Ingrid wants her biotech firm's coding teams to start every conversation on the most capable Claude model, while the staff doing routine drafting start on something else. As the Claude Enterprise admin she sees this as a settings change, and she hasn't mentioned it to finance.

The feature she needs is a per-role default model: a custom role can carry its own default model, which overrides the organization default for its members. Setting one calls for a heads-up to the budget owner, because per-role default models are where the spend settings begin.

Models use tokens differently and cost different amounts to run, and the most capable model is usually the most expensive place for routine work. Most members run the model they see when they start a new task, so the default steers most of the spend. Ingrid tells the budget owner which roles will get which default.